**`ToolUseContent` (MCP sampling, SEP-1577)**

`ToolUseContent` is the content block that represents a tool call in Model Context Protocol (MCP) sampling. SEP-1577, "Sampling With Tools", introduced it as one of the content types an assistant message can hold. It has four required fields: `type`, fixed to `"tool_use"`, the strings `name` and `id`, and an `input` object. The proposal was created on 2025-09-30 and is Final; it stands as a historical record, and the current specification takes precedence.

```typescript
interface ToolUseContent {
  type: "tool_use";
  name: string;
  id: string;
  input: object;
}
```